`processing_status` shows when a Message Batch (an array of Messages API requests submitted for batch processing) has been processed: the value is then `'ended'`. From that point the Anthropic Python SDK can fetch the output with `client.messages.batches.results(batch_id)`. Loop over the entries, and test `entry.result.type == "succeeded"` before touching the message content.

```python
import anthropic

client = anthropic.Anthropic()
batch_id = "batch_abc123"
result_stream = client.messages.batches.results(batch_id)
for entry in result_stream:
    if entry.result.type == "succeeded":
        print(entry.result.message.content)
```